When a project team at an advertising agency wraps up, a Python script tidies what the team leaves behind. One step is to drop the team's special access rule on a company plugin for drafting briefs.

The Claude Enterprise Plugins API calls that rule an installation setting, and the Python SDK removes it with `installation_settings.remove`. The target goes first as a positional argument, and the plugin ID is passed as the keyword `plugin_id`:

```python
client = anthropic.Anthropic()

removed_setting = client.organization.plugins.installation_settings.remove(
    "rbac_group_01F3xQqQzXyWvUtSrQpOnMlK",
    plugin_id="plugin_01Hq3vX8kZcN2mB7pR4tY9wL",
)

print(f"plugin_id: {removed_setting.plugin_id}")
```

Here the target is the team's group ID, which starts with `rbac_group_`. The call applies to organization-owned plugins and needs an Enterprise Admin API key with the `write:plugins` scope.